Order instructions and option instructions each have their own creation tool among those offered to Claude for a Questrade brokerage account: `create_order_instruction` for the first and `create_option_instruction` for the second. A third instruction tool is named `get_instruction`. All three are in the tool list that the Claude marketplace shows for the Questrade MCP server.